**Q: My plan is to prototype with async tools in Claude Managed Agents now and think about safety once it works. Reasonable?**

A: Reverse the order. Anthropic's guidance, titled "Use async tools safely", is meant to be read before you build with this beta feature.

How much it matters depends on your agent. The stakes are highest when a tool takes a risky step, such as running a deploy or making a payment, and the guidance is also aimed at applications that rely on approvals.

Async tools change how calls happen: scripts written by the agent make the tool calls, those calls run while the agent continues with other work, and a stop that halts the agent usually leaves its scripts open. Account for that in the design from the start.